A climbing gym chain is opening a new region and its developer sketches a single Terraform root: a new workspace at the top, a route-planning agent and its environment underneath.

The Anthropic Terraform provider (beta) can't do both in one `terraform apply`. It signs in before it plans, and the credential decides which workspace it acts in, so Claude Managed Agents resources can't be managed in a workspace that the same run creates.

The work splits into two configurations. The first creates the workspace with an organization-level credential. The second holds the agent and environment, runs with a credential for the new workspace, and names that workspace in its provider block:

```hcl
variable "organization_id" {
  type = string
}

variable "workspace_id" {
  type = string
}

provider "anthropic" {
  organization_id = var.organization_id
  workspace_id    = var.workspace_id
}
```

With `workspace_id` set, the provider stops if the credential acts anywhere else.